**Choosing which agent dispatched Claude Code sessions use**

Two controls decided the agent for sessions dispatched through `claude agents` after Claude Code 2.1.157 shipped on May 29, 2026. The standing choice lived in `settings.json`, in a field called `agent`, which that release began honoring for dispatched sessions. The other control was a flag that took precedence over the field: passing `--agent <name>` replaced the configured agent with the one named.

```text
--agent <name>
```